That a customer wants several parts quoted together is often the entire commercial point of a request for quotation, and the information disappears if the package is broken into separate inquiries. To preserve it, a request with multiple attachments is recorded as a single inquiry containing several line items. This rule comes from the customer-inquiry-intake skill of the Claude for Manufacturing plugin, which allows no exception to it.